Admin API keys are not accepted by the Workload Identity Federation (WIF) endpoints of Anthropic's Admin API, meaning the endpoints that manage service accounts, federation issuers and federation rules. The `x-api-key` examples shown for the general Admin API therefore do not apply to them. These endpoints authenticate with an OAuth bearer token that carries the `org:admin` scope, obtained through an interactive `ant` CLI login or through a federated workload.